Files ending in .py (Python), .js (JavaScript), .ts (TypeScript), or .jsx and .tsx (React) all count as code files that Claude Cowork can understand. The same holds for Java, C/C++, Go, Rust, Ruby, PHP, SQL and shell scripts. These are examples and not a closed set, since Anthropic says that Cowork, its product for multi-step knowledge work, handles pretty much any programming language.